`$ARGUMENTS` is a placeholder in a Claude Code slash command file that stands for all of the command's arguments as a single string. The placeholders `$1`, `$2` and `$3` are positional arguments, each standing for the argument in that position. The plugin-dev command-development skill groups both forms under the name dynamic arguments and shows them in a command's prompt content like this:

```markdown
- Arguments: $1, $2, or $ARGUMENTS
```